Deniz, a contractor, always launches Claude Code with the `--restricted` flag. Now he wants to run several tasks in parallel from one screen, where he types prompts instead of launch commands, and he sees no place to add the flag for each task.

He can pass it once when opening agent view, the research preview for dispatching and watching background sessions, which are conversations that keep running without an attached terminal:

```bash
claude agents --restricted
```

Every session dispatched from that view then starts in restricted mode, as if each had been launched with the top-level `--restricted` flag. Whether Deniz dispatches a bug fix, a pull request review, or a test investigation, each one gets the same treatment. Using `--restricted` with `claude agents` requires Claude Code v2.1.248 or later.